`experimental-claude-tag-2026-10-21` is the beta header of the Claude Tag API. That API includes the operations that add, read, update and delete the credentials in a Claude Tag Bundle, which Claude uses to call outside services from Slack. Two conditions apply to all of these operations: the feature has beta status, and only Claude Enterprise organizations have access to it.